Some Zoho Books owners cannot export a P&L for the month-end close, and the connector has no P&L endpoint to fall back on. The month-end-prep skill of Anthropic's Small Business plugin gives Claude a substitute built from two reads over one date range. Revenue is the summed `total` that `list_invoices` returns with `date_start`, `date_end` and `response_option=3`. Expenses recorded in `list_expenses` are deducted from it. Wherever the result is shown, it carries the words "invoiced minus recorded, not a P&L".